An iPhone hiking companion written in Swift lets Claude call tools for trail conditions and sunset times. The app keeps the conversation in dictionaries and serializes it to JSON for each Claude API request. Reuse of earlier turns works until the first tool call, and then it fails unpredictably even though the logged values look the same.

Key order is the likely cause. Claude prompt caching needs 100 percent identical prompt segments, and that includes stable ordering of the keys in `tool_use` content blocks, the blocks that record Claude's tool calls. Some languages, such as Swift and Go, randomize key order during JSON conversion. One request might list `trail` before `date` and the next reverse them, which breaks the cache.

The developer should serialize these blocks so the keys come out in the same order on every request, then confirm that `cache_read_input_tokens` in `usage` rises.